How far back can an export reach? A developer at a publishing house asks this while planning a one-time import of old claude.ai conversations into the company's document archive.

The Compliance API, whose chat, file and project endpoints serve Claude Enterprise organizations only, has an answer that depends on the organization. Chat, file and project content is retained for as long as the organization's retention policy allows.

A hard-deleted chat is not retrievable. Hard deletion happens in two ways: through the Compliance API itself, or after the organization's retention window expires. The import therefore cannot recover conversations that have already aged out, and it has to run before any cleanup job that calls the delete endpoints.

A chat that a user deleted in claude.ai is a different case. The API still lists it, with `deleted_at` populated, and returns its messages without their content.